**`scroll` (Claude beta browser toolset)**

`scroll` is the action in the Claude beta Messages API's browser toolset that scrolls at a viewport position. Its `target` must be a coordinate target, a point in viewport pixels. `scroll_direction` is one of `"up"`, `"down"`, `"left"` or `"right"`. The optional `scroll_amount` counts scroll-wheel notches, runs from 1 to 10, and defaults to 3. An optional `tab_id` is also accepted.

```json
{
  "type": "tool_use",
  "id": "call_1",
  "name": "scroll",
  "toolset_name": "browser",
  "input": {
    "scroll_direction": "down",
    "target": { "type": "coordinate", "x": 400, "y": 300 },
    "scroll_amount": 5
  }
}
```